**What the prefix check compares against**

The prefix check, run by Claude models with preserved thinking such as Claude Opus 5.6, judges each thinking block against that block's own record. The API takes what precedes the block in the current request and compares it with what the block's `signature` recorded when Claude produced it. The previous request plays no part. Sessions, IDs, and users are ignored as well, since only content matters, so identical content passes in a new request or in a fork of the conversation.